# Review: a draft plan for winding down Claude Tag

An admin drafted steps for retiring Claude Tag, Claude's Slack integration, at a company on Slack Enterprise Grid. Review comments follow each line.

> "Disconnect the Grid, and every workspace is cleared."

This holds only for workspaces with no pairing of their own. For those, an Owner's Grid disconnect stops Claude and deletes what a workspace disconnect deletes, plus the app's installation credentials (the tokens it uses to read and post). Individually paired workspaces remain connected with their data, so add a step to disconnect each one. Until that is finished, members' account links can remain, as can the sessions, memory, and routines in channels shared across the grid's workspaces.

> "Disconnecting those workspaces removes the app."

It doesn't. A workspace disconnect keeps the Slack app and its installation credential so that a workspace admin can pair again. Bundles, routines that members created in one-to-one direct messages, and Claude's posts in Slack also survive.

> "If the organization is on Zero Data Retention by then, skip the disconnects."

Keep them. Adopting Zero Data Retention or another restricted compliance configuration after pairing makes Claude stop responding in Slack and causes new pairings to be refused. It deletes nothing already stored. Each workspace has to be disconnected for its data to be deleted.

> "Alternatively, delete the Claude organization and we're done."

That step deletes all Claude Tag data for every paired workspace, and Claude stops responding. The Slack app is still installed afterward, though, and its installation credential remains until the app is uninstalled. Add an uninstall in Slack for each workspace. Note also that some records about a self-hosted Agent Proxy have no set expiry.